Tomasz runs a two-person carpentry workshop and has opened the signup form for Claude Max. He has his company's tax number ready on a sticky note, but he sees no box for it and suspects the page is broken.

The page is behaving as designed, because he has not yet filled in his address. During signup for a paid Claude subscription (Pro, Max, or Ultra), the Tax or VAT ID field shows up only after the address information has been entered. A second condition also applies: the address must be eligible for tax purposes. For an address that is not eligible, the field does not appear.

Tomasz should complete the address first and then look for the field. It is optional, so entering a tax identification or value-added tax (VAT) number is not a requirement of the form. If he does enter his number correctly, he can proceed with signup.